**Q: Which prompt openings should I stay away from when adding a product to a creator selfie with QuickDesign?**

The QuickDesign skill's avatar reference has a verb library, and it lists these openings as compose-style triggers, meaning wording that leads `nano-banana-2` to render a new image instead of modifying the selfie:

- "Compose a vertical 9:16 frame..."
- "Generate a UGC creator selfie video frame..."
- "Create an image of..."
- "Render a scene where..."
- "Produce a photo-realistic..."
- "Build a composition..."

The advice carries a condition: avoid them for UGC (user-generated content) ads unless the setting changes. The skill ships in the quickdesign plugin in the anthropics/claude-plugins-community repository on GitHub.